At a broadband provider, a customer must prove who they are, pass an eligibility check, and only then submit an application. A developer wants a skipped step to produce a helpful explanation, not something that looks like a crash.

Claude Commerce Agents (anthropics/commerce-agents) makes the backend, the code connecting the agents to a business's systems, enforce such sequences. Holding seats before confirming them is another one. The developer keeps the flow's state in the backend, keyed by session. If a call arrives before the step it depends on, the backend raises the developer's own exception class. That class is then mapped in an executor subclass (`domain_error`), so the tool result names the missing step instead of reading as a system failure. With the step named, the model tells the customer what comes first.